Mei has found the line behind a bug in Anthropic's TypeScript SDK, but before editing it she needs to learn whether a person or the code generator wrote it. The CLAUDE.md of anthropics/anthropic-sdk-typescript gives a check based on git history.

A commit the generator produced carries a `Stainless-Generated-From: <sha>` trailer, and a hand-written commit has none. That SHA is the generator's own output for the commit, with no hand-written code in it. Mei finds the latest one, fetches it and compares her file against it:

```sh
git log -1 --grep='^Stainless-Generated-From: ' --format='%(trailers:key=Stainless-Generated-From,valueonly)'
git fetch origin <sha>
git diff <sha> -- <path>
```

Lines that appear only on her side of the diff are hand-written. If the line she wants to change is in the generated commit, the fix probably belongs in the generator.